**All I want is a little note in the transcript whenever Claude is about to run a tool. I don't want my Claude Code mod to interfere with anything. How?**

Write a hook (an event handler) that observes the `tool.call` event: do your work first, then return `next(e)`, which hands the unchanged event `e` to the next handler.

```javascript
on('tool.call', async ($, e, next) => {
  // Runs before the tool does
  $.ui.log('Claude is about to use ' + e.tool)
  // Pass the event on unchanged
  return next(e)
})
```

`$` is the mods API and `e.tool` is the tool's name. Before each tool runs, a dim line appears in the transcript, prefixed with your plugin's name. For a plugin called `my-mod`, it reads `my-mod: Claude is about to use Bash`.